Two plugins in a real-estate company's repository received the same kind of file in one commit. Afterward, members still get the old version of the listing-writer plugin, while the brand-new valuation plugin exists but nobody can use it.

Both outcomes match how a plugin marketplace synchronizes in a Claude Enterprise organization when content scanning is on and the files are ones the scan cannot check. For an update to an existing plugin, the synchronization skips the update if it finds the problem, and the served version (the one members receive) stays as it was. A plugin that is new to the marketplace is stored, but its scan ends `errored`, which withholds it from members.

The Plugins API's `validate_repository` and `validate_archive` endpoints would have reported no error for these files, because validation runs no content scan.